**How Claude Code treats the body of a skill synced from claude.ai**

A synced skill is one that Claude Code downloads from a claude.ai account instead of reading from a file the user wrote on the machine. Its body, the Markdown instructions in `SKILL.md`, may contain `!` commands, which are shell commands embedded in the skill. Whether those commands run depends on the kind of session that loads the skill.

In a cloud session, `!` commands from a synced skill can run. They pass through the usual permission checks.

A Cowork session on the desktop is stricter. The synced body behaves as a local skill's body would, with one exception: each `!` command line is swapped for the `disableSkillShellExecution` placeholder. Synced skills aren't singled out here, because Claude Code makes the same substitution for every skill the user supplies in that Cowork session.

Terminal and VS Code sessions allow `!` commands under the usual permission checks and offer a switch to stop them. Turning on the `disableSkillShellExecution` setting blocks a synced skill's `!` commands. The setting reaches further than synced content, since it also stops `!` commands in the user's own skills and in plugins.

One more behavior applies to terminal and VS Code sessions. Four constructs in a synced skill can arrive at Claude as literal text: `!` lines, `@` file references, the `${CLAUDE_PROJECT_DIR}` placeholder, and the `${CLAUDE_SESSION_ID}` placeholder. An instruction that mentions `${CLAUDE_PROJECT_DIR}` may therefore show Claude those exact characters rather than a substituted value.